**Worked example: a company chatbot that analyzes data from several databases**

*The request.* An organization stores its data in multiple databases. Employees want to analyze that data by asking questions in an enterprise chatbot.

*Step 1: check the fit.* The Model Context Protocol (MCP) is an open-source standard for linking AI applications to outside systems, and this request is one of the things it can enable. With MCP, enterprise chatbots can connect to multiple databases across an organization, so that users can analyze data using chat.

*Step 2: classify the external systems.* AI applications like Claude or ChatGPT use MCP to reach three kinds of systems: data sources, tools and workflows. Databases are data sources, as local files are. If the team later wanted the chatbot to use a calculator or a search engine, those would count as tools, and a specialized prompt would count as a workflow. Connections of these kinds let the application access key information and perform tasks.

*Step 3: assign the two roles.* An MCP server exposes data and tools, so the work of exposing the databases is server work. An MCP client is the application side that connects to MCP servers, so a team developing its own chatbot builds it as a client.

*Step 4: state the outcome for employees.* They are the end-users, and for end-users MCP results in more capable AI applications or agents. Such applications can access user data and, when necessary, take actions on the user's behalf.